Nothing that Anthropic's Claude for Healthcare fraud-detection skill downloads or generates is stored beneath the plugin's install path. Fetched data and the output of each run go to `~/.claude/data/healthcare/fraud-detection/` instead. A user who wants the `fraud-detection` folder in another place changes its parent directory, normally `~/.claude/data/healthcare`, by setting the environment variable `$CLAUDE_HEALTHCARE_DATA`.